**Q: What's the order of operations when the Common Room prospect skill qualifies a pasted list?**

List Mode, the part of the Common Room plugin's prospect skill that handles a list supplied by the seller, has Claude work through six steps:

1. Read the list.
2. Split records already known in Common Room from new ones.
3. Look up the new ones in Prospector, Common Room's data on companies and contacts for net-new prospecting.
4. Score each row's fit.
5. Present the results.
6. Save the rows the seller approves.

Saving is the last step, so the seller sees the scored list before any record is created.